**A conversation about who calls what in a tunneled OAuth sign-in**

A new engineer asked a colleague why an MCP server in Claude Enterprise, already reachable through its MCP tunnel, still refused to sign anyone in.

"The tunnel reaches the MCP server," she said. "Sign-in also involves the authorization server, our identity provider, and two callers talk to it."

"Claude and who else?"

"The member's browser. It loads the authorization endpoint, so that URL has to be public or on a corporate network that the device is on. Claude calls the rest: the metadata, the token endpoint, and the dynamic client registration endpoint if one is used. Each of those must be public or on a tunnel hostname."

"Where does Claude learn the URLs?"

"By default, from the authorization server's metadata, usually `/.well-known/oauth-authorization-server` or `/.well-known/openid-configuration`, and from `/.well-known/oauth-protected-resource` on the MCP server. A private authorization server usually lists internal hostnames, and then sign-in fails."

"So a public identity provider is always fine?"

"No. If its source-IP allowlist blocks Anthropic's outbound IP addresses, sign-in fails as well. In both cases you send Claude's calls to the authorization server through the tunnel. You skip the work only when the server is public, publishes public endpoint URLs, and has no allowlist that blocks Anthropic."

"And how do we give Claude the right URLs?"

"Either a connector setting called Tunnel OAuth configuration holds them, or we publish split metadata, with one hostname for browsers and a tunnel hostname for Claude. Ask four things. Do clients on our network read either document to sign in? Is either one beyond our ability to edit? Do we prefer no tunnel hostnames in them? Does the server add its own issuer to the redirect after sign-in, like Keycloak? Any yes means the connector setting. Four noes mean split metadata."